An infrastructure agent built on the Claude API pulls server logs through tools while diagnosing outages. After many calls, the conversation is crowded with old log dumps and earlier reasoning. The engineer wants to drop those particular pieces without having the whole history summarized.

Context editing covers this narrower need. Server-side compaction (beta, for Claude 4.6 and later models and Claude Mythos Preview) summarizes earlier conversation and is the primary strategy, whereas context editing offers additional strategies for more specialized cases:

- **Tool result clearing** clears old tool results in agentic workflows. Here, it targets the stale log output.
- **Thinking block clearing** manages thinking blocks from earlier turns. On models that keep previous thinking blocks, those blocks stay in context unless cleared this way.

For the outage agent, tool result clearing addresses the logs and thinking block clearing addresses the old reasoning.